**Q: Daily or monthly rollup in TRES Finance: what's the cutoff?**

About 500 sub-transactions. The `tres-rollup-rules` skill in the TRES Finance plugin for Claude Code picks a rollup rule's interval, the period over which matching sub-transactions are consolidated into one entry, by the volume of the group. High-frequency groups of more than about 500 sub-transactions get DAY, and the rest get MONTH. A group of 2,000 sub-transactions would be proposed as a daily rule, while a group of 150 would be proposed as a monthly one. The skill writes the threshold as ">~500 sub-txs", so the figure is approximate.